**Q: Just checking: for a retail deck, the competitive-analysis skill in anthropics/financial-services points to same-store sales, inventory turns and sales per square foot? And does it handle logistics too?**

Yes, those three are exactly the key metrics the skill names for retail. They appear in its Step 0 table of industry-defining metrics, where the last one is written as "sales per sq ft".

Logistics has a row of its own with four metrics: volume, cost per unit, on-time delivery percentage and capacity utilization. In both cases the skill tells Claude to settle on the industry's metrics before the rest of the analysis and to use them consistently for every competitor in the deck.